# Worked example: tracing one `get_forecast` call in Rust

The Model Context Protocol (MCP) tutorial for revision 2026-07-28 builds a Rust weather server on the `rmcp` crate. This trace follows a client's call to the `get_forecast` tool with a latitude and a longitude.

**Dispatch.** No hand-written routing is involved. The method counts as an MCP tool because it carries the `#[tool]` attribute, and the `#[tool_router]` macro on the surrounding `impl` block generated the logic that routes the call to it.

**Two requests.** The tool first asks the points endpoint for a forecast URL and then fetches that URL. `NWS_API_BASE` is the weather service's base URL, and `make_nws_request` is the server's helper that sends a GET request and parses the JSON.

```rust
let points_url = format!("{NWS_API_BASE}/points/{latitude},{longitude}");
let Ok(points_data) = make_nws_request::<PointsResponse>(&points_url).await else {
    return Ok(CallToolResult::error(vec![ContentBlock::text(
        "Unable to fetch forecast data for this location.",
    )]));
};

let forecast_url = points_data.properties.forecast;
let Ok(forecast_data) = make_nws_request::<ForecastResponse>(&forecast_url).await else {
    return Ok(CallToolResult::error(vec![ContentBlock::text(
        "Unable to fetch detailed forecast.",
    )]));
};
```

If either request fails, its `else` branch returns `CallToolResult::error` wrapped in `Ok`, and the client sees a tool failure with the matching message.

**Trimming and answering.** On success, `.take(5)` limits the result to the next 5 forecast periods, which go into a `Forecast` struct alongside the latitude and longitude. The helper `format_period` turns each period into text, and the pieces are joined:

```rust
let text = forecast
    .periods
    .iter()
    .map(format_period)
    .collect::<Vec<_>>()
    .join("\n---\n");

dual_channel_result(text, &forecast)
```

The last helper, `dual_channel_result`, builds a `CallToolResult` with the readable text in `content` and the serialized `Forecast` in `structured_content`.